**Q: Two of our services list files from the same Claude Files API and get differently shaped JSON. One has `expires_at`, the other doesn't. Bug?**

Compare their headers first. The Files API left beta on the Claude API on August 19, 2026, and the `files-api-2025-04-14` beta header became optional, but it still selected the format. `/v1/files` requests that sent it kept working and returned the previous response format. Requests that omitted it got the current format, which brought file expiration (set `expires_in_seconds` when uploading, and read `expires_at` on file objects), pagination with `page` and `next_page`, and an `ids[]` filter for listing. If one service still sends the header, that accounts for the difference, and removing it changes the responses that service has to parse.